Planning an offline setup for a podcast-transcript cleanup agent, an engineer looks over the team's Kubernetes nodes and notices that each one runs a small local name-lookup cache. He asks whether that matters when the sandboxes are supposed to have no network anyway.

It does matter. In self-hosted Claude Managed Agents, `egress.mode: closed` is the setting under which sandbox pods, where the agent's shell and file tools run, should reach only your servers and the dispatcher, with no DNS server. A sandbox that can reach a DNS server on its own node, such as NodeLocal DNSCache, doesn't start in this mode. That holds on any Kubernetes cluster, whichever cloud it's on.

If the cluster is on Azure Kubernetes Service (AKS), there is a further step: `closed` mode has additional requirements there, and they have to be met before the mode is turned on.